**Whose account does Anthropic's on-call Claude Tag use, and how does it see monitoring data?**

Claude Tag has its own service account in the on-call setup run by Anthropic's Continuous Integration (CI) team, as engineer Sachin Malhotra described it on August 18, 2026. It has access to the tools an Anthropic CI engineer needs, such as Datadog or Grafana. An administrator set this up one time for the channel.

Beyond the on-call Slack channel, the team has Claude watch other relevant channels that also have Claude Tag as a member. Those channels give it additional context, such as service alerts, configuration changes or updates on PRs (pull requests).